**`error_response` in the Ruby MCP weather server**

`error_response` is what a tool returns in the Ruby weather server tutorial for the Model Context Protocol (MCP) when a request to the weather service fails. It takes a message describing the problem. The MCP client receives it as a tool result marked as an error, which lets the model see what went wrong. The `get_forecast` tool uses it when the detailed forecast cannot be fetched:

```ruby
forecast_data = make_nws_request(forecast_url)
return error_response("Unable to fetch detailed forecast.") unless forecast_data.is_a?(Hash)
```